**Seeing every file change Claude Code makes**

Audit logging and compliance scanning need to observe all file changes, including those Claude produces through shell commands in Claude Code. Choose by how often the check should run. Once per turn: scan the working tree from a `Stop` hook. Per tool call: extend the hook's matcher with `Bash|PowerShell` and run `git status --porcelain` in the script to find modified and untracked files. Adding only `Bash` leaves a gap. Either approach covers what a plain `Edit|Write` matcher cannot, since that matcher fires solely for the `Edit` and `Write` tools.